Each morning, a platform engineer named Darius exports an inventory of every tool that his company's assistant can call. His script assembles the report from saved chunks, some downloaded minutes ago and some just refreshed, and the totals occasionally disagree with the server.

The mismatch follows from how the Model Context Protocol (MCP) specification, version 2026-07-28, treats paginated lists. Each page is cached independently with its own freshness clock, and there is no consistency guarantee across pages, so data that changes between fetches can produce duplicates or gaps. Clients that require a consistent snapshot of the full list SHOULD re-fetch it from the beginning, without a cursor (the request parameter that selects a page). For the export, Darius skips his cached pages, sends `tools/list` with no `cursor`, and continues through the remaining pages. Ordinary lookups can still refresh a single expired page by its cursor.